**Q: My understanding is that ChatPlace lets Claude take real actions on a creator's Instagram account, not only give advice. Is that so?**

Yes. ChatPlace, an AI growth platform for content creators, built an MCP connector, an integration that lets Claude act directly inside Instagram. Anthropic's case study gives three examples of what a creator can ask Claude to do through it: research their audience, build an automation, or analyze content performance. The actions execute on the creator's live account. ChatPlace built the connector in addition to its two products, the content agent Virale and AI Agent, which handles DMs and comments.